**Q: Claude Code's Remote Control: which version added the CLI subcommand, and did access change afterward?**

Claude Code 2.1.51 added the subcommand for external builds:

```bash
claude remote-control
```

The changelog entry for 2.1.51 describes this addition as "enabling local environment serving for all users." Access to the feature did change in a later release: Claude Code 2.1.58 expanded Remote Control to more users. In order, then, version 2.1.51 brought `claude remote-control` to external builds, and version 2.1.58 widened the group of users who had Remote Control.